Two tickets sit in the backlog of a catering-quote agent on Opus 5.5: one says that prompt-cache hits are poor, the other that Claude's earlier reasoning disappears in long negotiations. The team plans them as separate projects.

They are probably one finding. Opus 5.5 has preserved thinking, the Claude API check that invalidates replayed `thinking` blocks when something earlier in the conversation was changed. Most edits that invalidate thinking also restart the prompt cache, so the code that trims old tool results is a suspect for both tickets. Fixing a thinking break usually shows up in the cache-hit numbers too, and an edit found while auditing for cache-breakers is the same finding as a thinking break. The two disciplines are very nearly the same. A sibling product whose harness is already append-only for prompt caching pays nothing extra for preserved thinking.